Arjun teaches an evening coding class and wants a short live example of a boss agent hiring workers, hearing back from them and sending them home, with no business logic to distract anyone.

The async subagents demo in the Claude Cookbook recipe "Async multi-agent orchestration" does this on the Anthropic Python SDK and asyncio, with the model set to `claude-opus-4-8`. All its tools are custom ones defined in the recipe. The lead agent gets this task:

```python
first_user_turn=(
    "Spawn three helper agents. Instruct each to sleep a different number of seconds "
    "(1, 2, 3), report back to you 'done, slept Ns', then wait for your further "
    "instructions. After that, check that they're running, collect all three reports, "
    "then dismiss all three helpers. Finish with a one-line summary."
),
```

The lead spawns three helpers with `create_subagents`. Each helper calls `sleep` for N seconds, reports "done" to the lead with `send_message`, then blocks on `wait_for_message` for further instructions. Meanwhile the lead checks `get_status` while they run, collects their reports with `wait_for_message`, and dismisses all three with `kill_subagents`.